One hundred or more merged pull requests, authored by one person in the last 12 months and merged into repos that person does not own, is the mark Anthropic uses for an active contributor. Developers who reach that number are among those Anthropic says should apply to the Claude for Open Source Program, which provides 6 months of Claude Max 20x for free.